**Our power users connect about 30 services each. Can a single vault hold all of those logins?**

One vault can't. Claude Managed Agents (beta) caps a vault at 20 credentials. A vault is the collection of credentials associated with an end user, holding MCP credentials keyed by `mcp_server_url` and environment variable credentials keyed by `secret_name`. Sessions reference vaults through a list, `vault_ids`, as in this Python SDK call:

```python
session = client.beta.sessions.create(
    agent=agent.id,
    environment_id=environment.id,
    vault_ids=[vault.id],
    title="Alice's Slack digest",
)
```

A session can reference multiple vaults, and when more than one contains a matching credential, the first vault with a match wins. The maximum of 20 applies per vault.